`ANTHROPIC_AUTH_TOKEN`, when it holds an admin token exported from Claude's `ant` CLI, contains a short-lived value that nothing renews in place. Once requests begin returning 401, rerun the export, which fetches a new token if the old one has expired:

```bash
export ANTHROPIC_AUTH_TOKEN=$(ant auth print-credentials \
  --profile admin --access-token)
```

Should the 401 responses continue, sign in again with the same `ant auth login` command you used originally, then run the export once more.